**We're on Legacy ZDR already. Must we move to EFS before touching Claude Opus 5.6?**

Not necessarily. Claude Opus 5.6 requires 30-day data retention unless your organization qualifies to use it with Zero Data Retention (ZDR). An organization with a Legacy ZDR arrangement might not need anything new, so first check whether you can use Claude Opus 5.6 under Legacy ZDR.

The other route is Enterprise Frontier Safeguards (EFS), the beta ZDR offering in which encrypted Sealed Safety Data is written to a bucket you own. If you're eligible for EFS, you can use it for Claude Opus 5.6. Without qualifying for ZDR on this model, the 30-day retention requirement applies. Amazon Bedrock and Claude Models on Google Cloud (Google managed) handle this model differently.